After a bulk run, a concert ticketing site found two groups of events with neither a description from Claude nor an error message. The cleanup script lumps them together as "missing" and skips both, which leaves some event pages blank.

The two groups are different result types in Claude's Message Batches API. A `result.result.type` of `"expired"` means that the request should be resubmitted. A type of `"canceled"` marks a request that was canceled. The TypeScript code can separate them while reading results:

```typescript
const toResubmit: string[] = [];
for await (const result of await client.messages.batches.results(
  messageBatch.id,
)) {
  if (result.result.type === "expired") toResubmit.push(result.custom_id);
  if (result.result.type === "canceled") console.log(`[${result.custom_id}] Canceled`);
}
```

Each `custom_id` in `toResubmit` identifies an original request, so the script rebuilds those requests and sends them with `client.messages.batches.create`. The canceled ones are logged for the team to review.